**Before I enable this: will the Benevity connector add anything to my Claude bill, or do I need to pay for something on Benevity's side?**

There is no extra cost. The Benevity connector, which gives Claude access to Benevity's database of verified nonprofit organizations, is free for all paid Claude plans. Those plans are Pro, Max, Ultra, Team, and Enterprise. A separate Benevity account isn't needed, so you have nothing to sign up for with Benevity. The condition to keep in mind is the Claude plan itself: the connector is available to users on one of those paid plans.